**Confirming that a stranger can't use the vault**

To check that the authorization server turns away an agent it has no record of, give such an agent the identical MCP server entry and vault, start a session, and ask for an MCP tool. The evidence is in the logs of your self-hosted Claude Managed Agents servers, found by session ID. Two values have to be there: `cause` set to `grant_refused` and `answer` set to `invalid_grant`. This is the third test of workload authorization grants (beta), the feature that gets each agent its own OAuth access token.